**My request to archive an MCP tunnel timed out and I can't tell whether it went through. Can I just send it again?**

Yes, resending is safe. With the Claude Admin API's Archive Tunnel endpoint, `POST /v1/organizations/tunnels/{tunnel_id}/archive`, a call against a tunnel that is already archived changes nothing and returns the tunnel. If the first attempt never landed, the retry performs the archival. The returned object's `archived_at` field holds the time of archival.

Check the tunnel ID before you retry, since archival is irreversible. Keep in mind too that this beta endpoint is deprecated in favor of `/v1/tunnels` on the Claude API and will be removed after a migration window.